The banner "This is a beta tunnel" marks an MCP tunnel in Claude Enterprise that runs Helm chart 2 (or earlier) or the research preview's Docker Compose file. Such a tunnel has no in-place upgrade. It must be replaced by a new tunnel, and the old one is kept working until then. The old install's chart must never be changed, because with Argo CD or `helm template` nothing stops chart 3 from replacing it.